The Connector Placeholder Convention is defined in the onboarding skill of the Claude for Financial Advisors plugin and applied by its `pre-meeting` skill. Before assuming a system isn't connected, Claude looks for its tools, without guessing a prefix like `mcp__orion__*`, because real connector tool names use opaque prefixes. If the tools are missing, Claude says where it would have pulled the data, offers a manual fallback (paste, upload an export, or skip) and keeps going. An unconnected custodian or research platform is the exception: it is omitted, and nothing is pasted in its place.